**`APIStatusError`, `error_code` and `type` in the Claude API Ruby SDK**

`APIStatusError` rescues every error response and any error event in a stream. Its `status` singles out statuses with no class, such as 402, and the error's `error_code` and `type` are symbols. Alongside it in `Anthropic::Errors`, `APITimeoutError` marks a client timeout, `APIConnectionError` takes every connection failure (client timeouts and mid-stream drops included), and `APIError` takes everything named here.

```ruby
begin
  # Claude API call
rescue Anthropic::Errors::APIStatusError => e
  puts "billing issue" if e.status == 402
  puts "rate limit type" if e.type == :rate_limit_error
end
```